Staring at an empty test file, the maker of a stargazing app built on the Claude API starts typing questions about meteor showers. Meanwhile, the app has been sending every conversation to Datadog since launch.

Those logs are the first place to look. When building an eval for a Claude app, meaning inputs plus a runner plus grading, production transcripts or logs are the highest-fidelity input source. They may live in Datadog, a database, S3 or a logging endpoint, so the first step is finding where they are and whether a sample can be pulled.

Conditions apply. The app's owner must be comfortable using the logs. Before anything is pulled, someone confirms whether a retention policy will force deletion and whether the logs hold PII that can't sit in a repo. When logs are unavailable, the order continues with bug reports, hand-written examples and finally synthesized cases.